Judging how big a research finding is takes four questions. How many users could benefit, going by product analytics, survey data or market data? Do they hit the issue daily, weekly, monthly or one time? Is it a blocker, significant friction or a minor annoyance? Would fixing it drive upgrades, retention or new customer acquisition? The answers are called addressable users, frequency, severity and willingness to pay, the four opportunity-sizing estimates in the synthesize-research skill of Anthropic's product-management plugin.